**Q: The agent printed a message saying the deploy worked, so I figured the turn was done. Is that a safe way to read the output of the Claude Managed Agents async tools tutorial program?**

A message about the deploy isn't the marker, since the agent's messages come in a different order on different runs and the release note draft may still follow. Look at the final line that the Python program prints:

```text
Session idle: end_turn
```

That line means the turn has ended. The program builds it from a `session.status_idle` event on the session's event stream, printing the event's `stop_reason.type` and then leaving its loop. An idle event with `requires_action` prints nothing, because a call is still waiting on the client at that point. Managed Agents, including async tools, is in beta under the header `managed-agents-2026-04-01`.